**Encryption key** is the setting on the Claude Console's Data retention page that attaches your customer-managed key to a Claude Platform on AWS workspace using Enterprise Frontier Safeguards (EFS, beta). The workspace's data is then encrypted with your own key. A key can be selected only after it has been created and registered. Attaching it is permanent, and it turns off some features, so review the limitations of customer-managed keys before saving.